Tools listed by a Model Context Protocol (MCP) server have to be converted into runnable tools before a Claude Managed Agents (beta) self-hosted sandbox worker can serve them. The Anthropic SDK does that conversion, but it depends on a separate MCP SDK being present alongside it. In Python, both are covered by one command:

```bash
pip install "anthropic[mcp]" "mcp>=1.24"
```

The converting functions are known as the SDK's client-side MCP helpers.